**Introducing a tool you didn't know about at the first request**

Some applications discover a tool only after a Claude conversation is underway, or need to revise a tool's input schema several turns in. A reference can't introduce such a tool, because a reference must name something already declared. The Messages API lets you append a system message that holds the complete tool definition instead. That is a by-value `tool_addition` block, a beta capability turned on by `inline-tools-2026-09-15`. It needs a model with mid-conversation system message support, for example `claude-sonnet-5-6`, and a platform that accepts the header: Microsoft Foundry, the Claude API, Claude Platform on AWS, or Anthropic-managed Claude Models on Google Cloud.